Marcus runs tooling for a game studio whose code is on gitlab.com. He doesn't want Claude Code calling GitLab's web API with git's saved token when someone runs `/ship` or `/steward`, the commands that get a merge request ready to merge.

The Claude Code setting for this is `sandbox.network.deniedDomains`. Marcus adds the host's name there, `gitlab.com`, with no port. The same approach works for Bitbucket and Azure DevOps hosts. Once the name is listed, Claude Code stops making the web API calls to that host.

Two consequences matter. First, the entry also stops `/ship`'s commit and push, so the command no longer does those steps. Second, it isn't a complete block on the host: git commands that Claude Code runs itself still contact it.